Background work can start another turn during a Claude Code run, so a run may produce more than one answer. To keep the answers of the earlier turns, version 2.1.353 of Anthropic's coding tool added them to the output of `claude -p --output-format json` under the name `earlier_results`. Anyone waiting for skills supplied by MCP servers to reach general availability also got that in Claude Code 2.1.353.